At 3 a.m., a burst of access records appeared for a science museum's Claude Enterprise organization. The developer's overnight job had logged nothing but 503 errors, so the first suspicion was that some other program held the same key.

The job's own retries are a sufficient explanation. It calls the Compliance API Security posture endpoint, `GET /v1/compliance/organizations/{organization_id}/security_posture`, where a failed request records one `compliance_api_accessed` activity just as a successful one does. This holds for a key for the parent organization or a key for a single organization on Claude Enterprise, provided that the request passed the key, scope, and version checks and carried no query parameter.

The developer should compare the activities with the job's attempts, failed ones included. For the errors themselves, a 503 with `error_code` `posture_evaluation_failed` calls for waiting out `retry-after`, and a 503 without an `error_code` calls for exponential backoff.